Tomás manages the telemetry pipeline at a game studio, and he wants the backend to hold no file contents or command output from Claude Code sessions. Developers are about to enable Code Mode, the experimental Claude Code feature in which Claude writes JavaScript that makes tool calls. That code can read far more than it ever shows Claude, so the conversation is a poor guide to what passed through.

If the OpenTelemetry backend shouldn't receive what calls from code return, Tomás leaves `OTEL_LOG_TOOL_CONTENT` unset. That one variable isn't enough. He also leaves these four unset, because each of them can send parts of the same output:

* `OTEL_LOG_TOOL_DETAILS`
* `OTEL_LOG_RAW_API_BODIES`
* `OTEL_LOG_ASSISTANT_RESPONSES`
* `OTEL_LOG_USER_PROMPTS`

The best time to settle this is before users turn on Code Mode, so he checks all five variables first.